**The Post-Deploy section of `/deploy-checklist`**

Post-Deploy is the third section of the checklist template defined by `/deploy-checklist`, a skill in the Engineering plugin from Anthropic's knowledge-work-plugins repository. It follows the Deploy section and lists four checkbox items for the period after a release has gone out, covering metrics, documentation, communication and ticket cleanup:

```markdown
### Post-Deploy
- [ ] Confirm metrics are nominal
- [ ] Update release notes / changelog
- [ ] Notify stakeholders
- [ ] Close related tickets
```